**Q: I'm starting with the Model Context Protocol. Do I have to write both the client and the server for my project?**

Usually you don't. In real-world Model Context Protocol (MCP) projects, a developer typically implements either an MCP client or an MCP server, and not both. Which one you write depends on your goal. If you have a service that you want other developers to use, you build the server. If you want your application to use third-party MCP servers that already exist, you build the client. You may see teaching projects that contain both halves, such as the CLI chatbot in the Claude Academy course "Claude with Amazon Bedrock", but that project combines them purely so that learners can watch the two sides interact.